**Creating a Notion database and changing its container attributes**

Exactly one `title`-type property has to be present among the `properties` when a new Notion database is made. Those properties are nested in `initial_data_source`, and the parent is given as a page, so the body reads `{parent:{page_id}, title, initial_data_source:{properties}}` and is sent to `POST /databases`. Later edits to the database's `title`, `description`, `icon`, `is_inline` or `parent` are container-level changes, and the notion plugin's notion-api reference in anthropics/claude-tag-plugins assigns them to `PATCH /databases/{id}`.